**Do Claude Code worktrees work in a repo with no remote?**

My side project is purely local and I've never added an `origin`. I read that Claude Code branches worktrees from the remote's default branch, so what happens in my case?

It still works. The default value of the `worktree.baseRef` setting, `"fresh"`, normally branches from the default branch on the remote, but it has a fallback. When the repository has no remote configured, Claude Code branches the new worktree from your current local `HEAD`.

The same fallback covers a second situation: a remote exists, yet `origin/HEAD` has no locally cached copy and can't be fetched. In both cases the worktree begins at your local `HEAD`.